Getting content online, sharing it and tracking it are jobs covered by eight tools in one Claude marketplace plugin. The hosting and upload names are `host_html_content`, `get_upload_url` and `finalize_upload`; the link and status names are `get_doc_url`, `get_share_link` and `get_doc_status`; and the tracking names are `get_tracking_snippet` and `track_html_page`. All eight belong to Docfarm, the plugin that converts content built with Claude into trackable links.